SignNow's MCP server for Claude, which links Claude to a SignNow eSignature account, includes six tools for embedded workflows. Three are base tools, and each has a template variant whose name adds the suffix `_from_template`:

```
create_embedded_invite
create_embedded_sending
create_embedded_editor
create_embedded_invite_from_template
create_embedded_sending_from_template
create_embedded_editor_from_template
```

These six are part of the server's total of 16 tools.